Model and token figures for a compaction sit on the spans of the model requests that the compaction makes. That placement took effect on December 16, 2026 for Claude Managed Agents sessions traced with Claude API tracing. If you have a saved query that totals compaction tokens, point it at those model request spans, since queries that take the values from `anthropic.compaction` need updating.